**Q: Our file server logs show the Claude add-in fetching the same skill files again whenever someone types `/`. How do I stop that?**

Add a `sha256` to each `url` entry in the `skills` array that your bootstrap endpoint returns to Claude for M365 (third-party deployments). The value is the SHA-256 of the file, as 64 hexadecimal characters.

```json
{
  "name": "memo",
  "description": "Drafts memos",
  "url": "https://skills.example.com/memo.zip",
  "sha256": "<64 hexadecimal characters>"
}
```

A pane that holds a copy then downloads the file again only when its `sha256` changes. Without one, the pane downloads the file each time it loads the array, including each time a user opens a list of skills. The hash must be right, because the add-in refuses a downloaded file that doesn't match it.